**I went looking for a Claude feature in my work account and couldn't find it. We're on the Team plan. Could my company have switched it off?**

That is possible. On a Claude for Work plan, whether Team or Enterprise, your organization determines which Claude services and features you can access in your account, and it may choose to limit certain functionality. A feature missing from a Work account can therefore reflect a decision your organization made.

The organization's designated Primary Owner manages your Work account, so that is a sensible person to ask. The Primary Owner can also give guidance on any internal policies that the organization has for using its Claude for Work plan.